PR Steward, a Claude Code feature, depends on a failed check to start by itself on a listed bot's github.com pull request. If no check failed in the 24 hours after the pull request was last opened, reopened, marked ready for review, or pushed to, PR Steward doesn't start on its own. Comment `@claude steward` on the pull request to start it.